`anthropic` is Anthropic's official Python library. It provides access to the Claude family of models, which can understand both text and images. The Claude Cookbook tutorial "How to build a RAG system using Claude and MongoDB" (March 6, 2024) describes the package this way and installs it alongside four other libraries. In that tutorial's chatbot, Claude models generate responses from context retrieved out of a MongoDB database.

```python
%pip install pymongo datasets pandas anthropic voyageai
```